Hurrying before a meeting, Sofia starts Claude Code's Remote Control in a repository she just cloned. A question flashes up, she taps Enter out of habit, and the command quits with a `Remote Control did not start` message naming her directory.

The question was `Trust <directory>?`, which `claude remote-control` asks in a terminal when the directory hasn't been trusted yet. Pressing Enter counts as declining, just like answering `n`. Either way the command prints that message and exits with code 1.

Nothing needs repairing. Sofia runs the command again, using the shorter alias if she likes, and answers `y` this time:

```bash
claude rc
```

This in-terminal question exists from v2.1.284 on; before that version the command never asked.